Deleting a workspace's External Storage settings from a Terraform file does not detach the storage or reset anything. With the public beta Anthropic Terraform provider, the workspace holds on to its existing values and the next plan shows no change, whether one member was removed or the entire block. The reason is that Terraform manages only those members that are actually set in the `inference_data_privacy` block of the `anthropic_beta_workspace` resource.